**I've led teams for years and I'm wary of one-way talks. My understanding is that the sessions in the claude.com Leadership in Engineering series leave room to question the speaker. Correct?**

That's correct. Anthropic lists three things that each session of the webinar series "Guest Lecture Series: Leadership in Engineering" covers, and one of them is open discussion and Q&A with the speaker. The other two are lessons from leaders who are running large engineering teams today, and "Clear learning objectives you can evaluate, apply, or debate." Attendees can therefore weigh a session's objectives, put them to use or argue with them, and they can raise questions with the guest. The views that speakers express in these sessions are their own, not Anthropic's.